**Troubleshooting: Reasoning Dropped Partway Through a Claude Conversation**

**Symptom.** On Claude Fable 5.1, which has preserved thinking, the Claude API returns a 400 error or, under `drop_block`, discards earlier `thinking` blocks. Either outcome can follow when the prefix you replay (system prompt, tools, prior messages) differs from the one each block's signature recorded.

**Gather evidence.** The migration workflow's `drop_block_probe.py` replays a capture with the controls enabled and logs each drop with its reason, by turn and by conversation. Its `--self-test` uses three requests to show the check is active and exits non-zero otherwise. The probe and its companion `prefix_diff.py` are Python 3 scripts without dependencies, found in `shared/preserved-thinking-migration/`. Only live probe runs need credentials, which are never printed.

**"It began when we switched models."** A model switch does not count as a prefix edit. Whether the current model can read a block is decided by a separate model check, so leave the switch out of your list of prefix causes.

**"It began after a background summary was swapped in."** On-demand compaction, available under the `compact-2026-09-04` beta, makes background and keep-tail compaction append-only. Outside that beta no client-side append-only form exists. Strip thinking from the kept turns or send `drop_block` starting at the swap, and prefer simple, synchronous compaction.

**"It began when a tool's schema was updated."** Under the `inline-tools-2026-09-15` beta, a `tool_addition` can deliver the new definition for the same name without rewriting history. If you are not using that beta, freeze the originally sent definition for the whole conversation, or publish the revision as a newly named tool.